For analysis of ARR (annual recurring revenue) cohorts, LTV/CAC (customer lifetime value against customer acquisition cost) and retention, Anthropic's Claude for Financial Services repository offers a dedicated slash command. Its description reads "Analyze unit economics (ARR cohorts, LTV/CAC, retention)", and it ships with the vertical plugin for private equity. On GitHub, the definition sits in `anthropics/financial-services` at this path:

```
plugins/vertical-plugins/private-equity/commands/unit-economics.md
```

The command is called `unit-economics`.